Twenty-five example workflows from CrowdStrike's Content Library act as reference implementations for Falcon Fusion workflows built with Claude. "Production-grade" is the term that the Claude marketplace listing applies to them. All 25 are included in the CrowdStrike Falcon Fusion plugin, which creates Fusion workflows from a natural language prompt.